**Q: Our hook plugin comes from a marketplace marked `"required"`, so it's exempt from `allowManagedHooksOnly`, right?**

No. In Claude Desktop on 3P, setting `allowManagedHooksOnly` to `true` in the Claude Code managed settings stops users' own hooks and also the hooks of plugins that Claude Desktop delivers. That includes plugins from a marketplace whose `installationPreference` is `"required"` in `allowedPluginMarketplaces`.

Two kinds of hooks keep running. The first kind is the hooks written under the managed settings' own `hooks` key. The second is the hooks of a plugin that the same managed settings install and turn on, through `extraKnownMarketplaces` and `enabledPlugins`. To keep your check active, either move it under the `hooks` key or have the managed settings install and enable the plugin.